Fatima's legal research tool uses a lead AI agent that directs several specialists. On short jobs it works well, but on long ones the lead agent loses track of earlier findings, reasons less sharply and sends conflicting instructions. She suspects a design problem.

Anthropic's guide "Building Effective AI Agents" names context management as the key challenge of hierarchical multi-agent systems. The orchestrator, the agent that coordinates the others, may find its context growing too complex for one agent to manage effectively, which creates performance bottlenecks as agents struggle to stay coherent across extended interactions. The guide lists three ways this shows up: context window overflow, degraded reasoning performance, and coordination failures between agents. Fatima's symptoms match that list, and the guide says successful implementations need solid context management strategies.